Numbered lines like `     1\t<guidelines>`, where spaces pad the line number and a tab separates it from the text, are how a memory file's content is presented to Claude. In the example for one file, they come after the sentence "Here's the content of /memories/customer_service_guidelines.xml with line numbers:". The application returns this as `tool_result` content when Claude issues `view` on that file with the Claude API's memory tool, which Claude 4 and later models support.